**Doesn't the tool-use limit already cap my costs?**

*My reasoning: self-hosted Claude Managed Agents stops a turn with `tool_use_limit_reached_error`, so runaway spending is impossible. My client sends a `user.message` each time it sees that error, so jobs finish overnight.*

Your automatic message removes the stopping point that you're counting on. The error ends a turn, and a `user.message` continues the session. A client that answers every such error keeps the session going, and without a session budget nothing caps what it can spend.

Set a session budget on any session that this client drives. Watch the unit when you do: a Managed Agents budget amount is in cents, so "500" means $5.